A grant-writing tool shows a "Keep going" button when its research agent on `claude-opus-5-6` wraps up because its token allowance ran out. The developer wants to know what allowance the agent has after the button sends this message:

```json
{ "role": "user", "content": "Continue." }
```

The allowance is a task budget, a Claude Platform beta feature (header `task-budgets-2026-03-13`) that gives Claude an advisory token figure for one agentic turn. A turn is everything Claude does in response to one user message without tool results. Because "Continue." carries no tool results, it starts a new turn with a fresh budget.

One condition limits how much room that provides. Today, the countdown Claude receives still counts earlier turns' history while that history remains in the context. If the previous research is still in the conversation, it counts during the new turn.